The payroll-prep skill in Anthropic's small-business plugin handles wage accruals conditionally. If the owner accrues wages at month end, the portion of the pay period worked in the prior month gets an accrual entry and a reversal. Claude is told to ask once whether the owner accrues and to remember the answer. The skill states that most small businesses do not accrue, and that adding accruals to books that have never had them makes the year harder to close, not easier.